# Decision guide: settings sources when migrating to the Claude Agent SDK

Teams moving from the Claude Code SDK to its renamed successor, the Claude Agent SDK, meet an option that chooses which settings files on disk an agent loads. TypeScript calls it `settingSources` and Python calls it `setting_sources`. The questions below decide what to do with it.

**Does the migration itself require a change to this option?** It does not. In v0.1.0 the Claude Agent SDK default was changed for a short time to load no filesystem settings, and it was reverted afterward. No migration step for settings sources remains.

**Should the agent run isolated from filesystem settings?** If not, leave the option out. If so, pass an empty list in the language of the project.

For TypeScript:

```typescript
import { query } from "@anthropic-ai/claude-agent-sdk";

const isolated = query({
  prompt: "Hello",
  options: { settingSources: [] }
});
```

For Python:

```python
from claude_agent_sdk import ClaudeAgentOptions

options = ClaudeAgentOptions(setting_sources=[])
```

The Python `options` object then goes to `query()` as its `options` argument.

**Is the project on Python SDK 0.1.59 or earlier?** Upgrade first. Those releases treated `setting_sources=[]` exactly like leaving the option out, so the empty list produced no isolation. Depend on it only with a version past 0.1.59.

**Does the design assume that the empty list blocks every input?** Revise that assumption in both languages. The option does not control everything the SDK reads, and some inputs are still read when `settingSources` is `[]` in TypeScript or `setting_sources` is `[]` in Python.